**Telling whether an auto-connect token exchange worked**

To find out whether a user actually received an access token for an MCP server via enterprise managed authorization (auto-connect), an administrator looks in the Claude Compliance API activity feed (`GET /v1/compliance/activities`) for activities of type `mcp_server_managed_auth_token_exchanged`. A rejected exchange is marked "failure" and a completed one "success", and the optional field carrying that value is `outcome`. The human-readable label the server had at that moment, if one is available, appears in the optional `mcp_server_name`. Repeated failures with the same cause may be reported only once until the cause changes.